**Changing how long logs, traces, and metrics are kept**

To shorten or lengthen the retention of logs, traces, or metrics from self-hosted Claude Managed Agents, adjust the systems that receive them. Three of your own components govern the period: the log pipeline, the collector, and the tracing backend. Retention rests with them because the component that produces the data, the self-hosted Managed Agents server, holds no log files of its own and has no stored traces or metrics.